**Q: I inherited a Claude API project whose system prompt has three paragraphs explaining each tool and its arguments. Is Claude blind to the tools without them?**

No. The tool schemas passed in `tools` already render into the request, so Claude sees them with no help from the system prompt. Prose that restates them only inflates the prefix, the opening part of the request that is sent on every call. Delete those paragraphs.

Plan the rollout, because this edits `system`. Apply it to new conversations only where your harness allows. A conversation already in flight restarts its prompt cache when the change deploys, and on models that run the preserved-thinking check, the thinking blocks in its history become invalid.